Billing for dropped thinking blocks has two sides. When a Claude API caller opts in to `drop_block`, `thinking` blocks that fail the preserved-thinking check are discarded, and those blocks aren't billed. A cost remains: a model with preserved thinking, such as Claude Fable 5.2, re-creates the reasoning it can no longer read, and that can increase output tokens.